**Null and an empty list are different allowlists**

Marguerite built a dashboard that shows her biotech company's permitted domains for the standalone Claude Science desktop app. Her code converts missing values to empty arrays, and after a colleague reset the list, the dashboard announced "no domains listed."

Her data comes from the Compliance API feed at `GET /v1/compliance/activities`, specifically the `claude_science_network_allowlist_changed` update inside `ClaudeOrganizationSettingsUpdated` activities. This update gives null and `[]` separate meanings:

- Null means no list is saved, so Claude Science's built-in allowlist applies. In `current_value`, it means this change reset the list. In `previous_value`, the list had never been saved or had since been reset.
- An empty list means a list is saved and has no domains on it.

The dashboard should show "built-in allowlist" for null and reserve "no domains listed" for the empty array.